**IAM roles, KMS key, bucket name: when they become organization-bound**

IAM roles, the KMS key and the bucket name are three parts of a customer-owned Amazon S3 storage setup for Enterprise Frontier Safeguards (EFS, beta). All three should be treated as tied to your organization, and the tie starts once any of the organization's Claude workspaces has used the bucket. Bear this in mind when you retire the bucket through the Admin API and plan what to do with its resources.